**I keep making typos in those long model IDs when I set up Claude Desktop for our provider. Is there some way to pick models from a list?**

Yes, in Claude Desktop 20.10192.0 or later on third-party (3P), provided that your provider and credential kind support model discovery. Open the in-app configuration window and click **Test model discovery**. Then use the **Choose a model** menu under the model list to add the models that the test found. They become entries of `inferenceModels`, the key that lists the models the picker offers, without any ID typed by hand.

Microsoft Foundry is an exception, because it has no such test. If your Foundry deployments have names of their own, enter those names yourself.